**Lab: dispatching Claude's bash requests by hand**

*Goal.* Turn responses from the Python SDK into results, one turn at a time. You need a request that declares `{"type": "bash_20250124", "name": "bash"}` and a `bash_session` object wrapping one long-lived bash process, with `execute_command` and `restart` methods.

*Part 1: dispatch.* Apply this code to a `response`:

```python
tool_results = []
for content in response.content:
    if content.type == "tool_use" and content.name == "bash":
        if content.input.get("restart"):
            bash_session.restart()
            result = "Bash session restarted"
        else:
            result = bash_session.execute_command(content.input.get("command"))

        tool_results.append(
            {"type": "tool_result", "tool_use_id": content.id, "content": result}
        )
```

The two comparisons select bash calls and ignore other blocks. Confirm that each call produced exactly one `tool_result`, that `tool_use_id` equals the call's `id`, and that `content` holds the output.

*Part 2: reply.* Put the whole list into a single `user` message placed after the assistant's `tool_use` message, and send the conversation again with the bash tool still in `tools`. Check `stop_reason`. A value of `tool_use` means another round of running and returning. Claude either asks for its next command in the same session or completes its answer.

*Part 3: observe state.* Execute `cd /tmp && pwd`, then `pwd`. The second call prints `/tmp`, because both ran in the same process. This carry-over lets Claude install a package, create a script and run it across three separate calls.

*Part 4: restart.* Feed the dispatcher a block whose input is `{"restart": true}`. No command runs, and this method replaces the shell:

```python
def restart(self):
    self.process.kill()
    self.process.wait()
    self.__init__()
```

The result returned to Claude is the confirmation string "Bash session restarted".